Anyone interested in how Model Context Protocol tools, resources, prompts and tasks could be organized beyond flat lists is free to join the meetings on that topic. The schedule appears on meet.modelcontextprotocol.io, where the tag to look for is `progressive-disclosure-wg`. On the MCP Contributors Discord, the matching channel is #progressive-disclosure-wg. Both belong to the MCP Progressive Disclosure Working Group.